Before writing any code, Ingrid, a new workspace administrator at an engineering firm, wants one terminal command to check that she can see her organization's Claude bot accounts. She notices that the standard command reads a variable called `ANTHROPIC_API_KEY` and reaches for her Admin API key.

The curl call for List Service Accounts, in the Claude API's beta organization API, is:

```bash
curl https://api.anthropic.com/v1/organizations/service_accounts \
    -H 'anthropic-version: 2026-10-21' \
    -H "Authorization: Bearer $ANTHROPIC_API_KEY"
```

The variable name is misleading for this endpoint. Despite it, the bearer value must be an OAuth access token with the `org:admin` scope, because Admin API keys are not accepted. Ingrid gets the token from `ant auth login --scope org:admin` or from a workload identity federation rule. A 200 response contains a `data` array of service accounts and a `next_page` cursor.